To spread company details across the page without visible borders, the S&P Global plugin's tear-sheet skill uses a single-row, full-width table split into two halves of 50%. The cells are white and borderless. Every `{ label, value }` object passed in appears as its own paragraph, the label in bold and the value in regular weight, at docx size 18. Entries in `leftFields` fill the left cell and entries in `rightFields` fill the right cell of this table, which `createHeaderBanner` creates.

```javascript
const noBorder = { style: BorderStyle.NONE, size: 0, color: "FFFFFF" };
const noShading = { type: ShadingType.CLEAR, color: "auto", fill: "FFFFFF" };
```